**Q: How are the shopping agent's features packaged in the repository for Anthropic's commerce blueprint?**

A: As skills and tools. The repository for Anthropic's blueprint for commerce agents on Claude provides the shopping agent's capabilities in six areas: catalog search, multi-item planning, deep research, personalization, customer care and in-conversation UI. The shopping agent is the customer-facing one that lives in a company's app or website. In-conversation UI relates to its ability to show products, comparisons and the cart right in the conversation rather than only as text.